Datasite's listing in the Claude marketplace names the plugin's intended audience as advisors, bankers and corporate development teams. The plugin connects Claude to a Datasite virtual data room for mergers and acquisitions work. The listing makes two short claims, "No workflow interruptions" and "No security trade-offs," and says the plugin is "backed by the enterprise security and permissioning every transaction demands."